**How do I take someone out of one workspace through the Claude API?**

A contractor finished their project and I want to script their removal from our workspace. Is there an endpoint for that?

**Answer:** There is. The Claude API has a Delete Workspace Member endpoint among its beta organization endpoints, and it removes a user from a workspace in your organization. Send an HTTP `DELETE` request to this path:

```
DELETE /v1/organizations/workspaces/{workspace_id}/members/{user_id}
```

Replace `{workspace_id}` with the ID of the workspace and `{user_id}` with the ID of the contractor. Together the two IDs identify the membership to delete. A successful call responds with HTTP 200 and an object whose `type` is `"workspace_member_deleted"`.